**Why subtype checks alone are not enough in the Claude Agent SDK**

Connection failures and process failures produce no result message, so code that only inspects result subtypes never sees them. Error results do reach those subtype branches, but an exception follows afterward. Both cases call for `try/except` in Python, or `try/catch` in TypeScript, around the message loop, because a single-shot `query()` raises or throws once it has yielded an error result.

```python
import asyncio
from claude_agent_sdk import query, ClaudeAgentOptions, ResultMessage

schema = {"type": "object", "properties": {"name": {"type": "string"}}, "required": ["name"]}


async def main():
    try:
        async for message in query(
            prompt="Extract contact info from the document",
            options=ClaudeAgentOptions(
                output_format={"type": "json_schema", "schema": schema}
            ),
        ):
            if isinstance(message, ResultMessage):
                print(message.subtype)
    except Exception as error:
        print(f"Session ended with an error: {error}")


asyncio.run(main())
```